A consultant who sets up Celigo for small manufacturers has added the Celigo plugin to Claude. Before a client call, he wants a quick list of the shortcuts he can type for specific jobs.

The Celigo plugin's slash commands include these six:

```
/celigo-handlebars
/celigo-mapping
/celigo-plan-integration
/celigo-review-config
/celigo-sql
/celigo-troubleshoot
```

Each one targets a single task. `/celigo-handlebars` authors or debugs a Handlebars expression, `/celigo-mapping` builds a field mapping, and `/celigo-plan-integration` plans a new integration without creating anything. `/celigo-review-config` checks a pasted resource config against best practices, `/celigo-sql` writes SQL for a database export or import, and `/celigo-troubleshoot` diagnoses a failing, partial, empty, or stuck flow, staying read-only until he asks for the fix.